The Microsoft 365 connector, Anthropic's hosted integration between Claude and Outlook, SharePoint, OneDrive and Teams, has a built-in confirmation safeguard on its write tools. In chat and in Cowork, Claude asks the user to confirm before it sends or forwards an email, sends a Teams message, sets an automatic reply, or creates, changes, deletes or responds to a calendar event. The safeguard applies outside the "Automatically approve" and "Skip all approvals" modes. A user who is permitted to choose Always allow for one of these tools, and does so, is no longer asked about that tool.